**Q: When Claude asks my app to view a file or swap out some text, which fields should I pull from the tool input?**

With Claude's Text Editor Tool, start with `command`, which says which operation Claude wants. A `view` request carries `path`. A `str_replace` request carries three fields: `path`, `old_str` and `new_str`. In Python you can read them from the input like this:

```python
command = tool_input.get("command", "")
path = tool_input.get("path", "")
old_str = tool_input.get("old_str", "")
new_str = tool_input.get("new_str", "")
```

A view request, for example, can look like `{"command": "view", "path": "./main.py"}`. Pass `path` to your view function, and pass all three values to your replace function. Those functions are yours to write, because only the tool's schema is built into Claude.